**My setup script worked the first time, but on the second run adding a credential to my Managed Agents vault gave a 409. What am I colliding with?**

You are colliding with the credential that the first run created. In Claude Managed Agents (beta), a vault stores credentials, and each active credential in it needs a unique key. For MCP credentials the key is `mcp_server_url`. For environment-variable credentials it is `secret_name`. Creating a second active credential with the same key in the same vault returns a 409.

So a vault can't hold two active credentials named `NOTION_API_KEY`, or two for the same MCP server URL. Uniqueness counts only active credentials. To get past the conflict, update the secret value on the existing credential, or archive the old credential, which frees its key for a replacement.